**Q: Managed connector auth in Claude: who actually vouches for the user's identity?**

That depends on the identity source set for the connector. Under Enterprise-managed auth (Team and Enterprise plans), where an admin authorizes connectors for the whole organization, each Claude connector uses one of two sources:

- **IdP-managed:** your organization's identity provider (IdP) signs the user into the connector. It relies on single sign-on being enabled on Claude and on the connector.
- **Claude-issued (beta):** Claude tells the connector directly which user signed into Claude. No identity provider or single sign-on is required.

The choice is made per connector. A connector uses one identity source at a time, and you can switch later on the same setup screen.